**Creating a session from a language with no SDK in use**

Calling the agents or sessions endpoints of Claude Managed Agents (beta) straight over HTTP means supplying three things by hand: the API key, an API version, and the beta opt-in. Here is a set that passes the key as a bearer token:

```
Authorization: Bearer <key>
anthropic-version: 2026-10-21
anthropic-beta: managed-agents-2026-04-01
```

Sending the key in `x-api-key` works equally well. The version shown is an example value, but some `anthropic-version` header is required. Memory store requests swap the beta value for `agent-memory-2026-07-22`.